"Multiple Conditions → Criteria List" is a pattern from the plugin-dev toolkit's hook migration guide (anthropics/claude-plugins-official). It applies when a Claude Code command hook's script joins several conditions with `||` in one `if`. The replacement is a numbered instruction for a prompt hook, which an LLM evaluates.

Before:

```bash
if [ condition1 ] || [ condition2 ] || [ condition3 ]; then
  echo "Invalid" >&2
  exit 2
fi
```

After:

```
"Check: 1) condition1 2) condition2 3) condition3. Deny if any fail."
```